# Anatomy of a compliance review item

When you read a flagged message through the Safety Cases API (beta, part of the Compliance API), the result is an object whose `type` is `compliance_review_item`. It describes one message listed by a Safety Case, which is a case Anthropic sends an organization to investigate.

The top level identifies the message with `item_id`, `organization_id`, `workspace_id`, and `user_profile_id`. A `read_reason` field holds a value such as `{ "type": "safeguards_review" }`. Two timestamps accompany these: `created_at` and `content_expires_at`. The expiry falls no later than 28 days after the message's own `created_at`. In one example read, `created_at` is `2026-11-23T17:58:12.482913Z` and `content_expires_at` is `2026-12-21T17:58:12.482913Z`. A case that remains open does not postpone the expiry, and a message can become unreadable sooner, so save each message when its case arrives.

The `actor` field names the sender. Anthropic records one sender at most, and the field is `null` when none was recorded. Finding the person who typed the prompt takes your own logs of message IDs.

The `details` object carries the message itself. For a message, its `type` is `message`, and it contains `message_id`, `model`, `content`, and `content_unavailable_reason`. Inside, `details.content` has a `type` such as `create_message` and holds the stored `request` and `response`. When no response was stored, `response` is `null`.

That content differs from what originally passed through the API. Anthropic shortens some URLs to their host, redacts MCP server tokens, and strips thinking blocks. It can also substitute resized images or a placeholder for an image or a document.